**Q: Which parts of a request does the preserved-thinking prefix comparison even look at? We tweak other settings per call.**

It looks at `system`, `tools` and `messages`; request parameters outside those three are ignored. One caveat: a separate model check decides whether the current model can read a block at all. Within `messages`, one turn split into several messages is not a difference, and the prefix comparison skips the thinking blocks themselves. Their order has its own rule: the blocks you keep must be a contiguous window of the original sequence, with no middle removal or reorder. This describes the Claude API on preserved-thinking models: Claude Fable 5.1/5.2, Mythos 5.1/5.2, Opus 5.5+, Sonnet 5.5+ and Haiku 5.5.